**I've been handed the "end unfinished turns" chore after an unpause on our self-hosted Claude Managed Agents server. What do I send, and where do I look?**

First confirm that you're acting as an administrator, because this task is done as one. Then build your list: every session of the agent that hasn't ended, plus the sessions of coordinators that use the agent and aren't paused.

For each session:

1. Send a `user.interrupt` event with nothing else in the request.
2. Wait a few seconds and read the session's status.
3. List its events with `order` set to `desc`, which puts the newest first. The C# and Go SDKs spell the parameter `Order`.

One round may not be enough, since the agent can start running again after an interrupt, so repeat as needed.